# A pairing session: first calls to the Claude Compliance API

**Ana:** My first request to `GET /v1/compliance/activities` came back 404 with just `Not found`. Is the feed empty?

**Dev:** A bare `Not found` means either the request didn't authenticate or the path doesn't exist, and list endpoints return it like any other. Check `x-api-key` and the path. The Security posture endpoint is the exception, because there that message doesn't signal an authentication failure.

**Ana:** The header was missing. I added our Console Admin API key, the `sk-ant-admin01-...` one, and the feed works. How do I see only chat creations?

**Dev:** Pass an activity type to the `activity_types[]` filter. `claude_chat_created` is one of those values.

**Ana:** Next I want the chats themselves, but that call returns 403.

**Dev:** A key from the Claude Console's Admin keys page can't hold `read:compliance_user_data`. For user data, create a Compliance Access Key in claude.ai with that scope selected. Those begin with `sk-ant-api01-`. If the Activity Feed were your whole job, the Admin key would do.

**Ana:** There's an old Compliance Access Key in our vault. Its single scope is `read:compliance_org_settings`. Could it at least read organization settings?

**Dev:** No. That scope is retired, so the key gets a 403 `permission_error` from the settings endpoint every time.

**Ana:** Can I add a scope to it?

**Dev:** Scopes are immutable. Create a key with `read:compliance_org_data`, point the integration at it, and delete the old one afterward. A key that already has `read:compliance_org_data` isn't touched by the retirement.